`/corporate-legal:tabular-review`, a command in the `corporate-legal` plugin of Anthropic's `claude-for-legal` repository, accepts three options for input, output and sampling. `--docs <path>` names the document source, which can be a local folder, a Drive folder ID or a VDR (virtual data room) path. `--output <xlsx|gsheets|csv>` sets the output format. `--sample <n>` sets how many documents the schema check uses, with a default of 5. Leaving out `--docs` or `--output` causes the skill to ask the user.